`client.messages.batches` is the entry point to the Message Batches API in the Anthropic Python SDK. The Message Batches API is the Claude API feature that processes Messages API requests asynchronously, and its REST endpoint is `POST /v1/messages/batches`. The `client` object comes from `anthropic.Anthropic()`, and batch operations such as `create`, `retrieve` and `results` are methods on `client.messages.batches`.

```python
import anthropic

client = anthropic.Anthropic()
batches = client.messages.batches  # create, retrieve, results
```